Anthropic's August 20, 2026 post on Claude Academy lists five learning design principles that its educational materials follow. The first is that AI education should increase human agency. The second is that mindsets matter. The third holds that safe and effective AI use extends far beyond the interactions someone has with AI. The fourth is that learning takes effort. The fifth says that once you learn to use AI, it can supercharge your learning on any topic.